There is a window during which Intune stops enforcing Claude Desktop settings on a device: it lasts until recreated profiles arrive there. The gap comes from a process in which the old profiles and the old ADMX import are deleted, the new files are imported, and the profiles are built again. Record each profile's values and assignments before deleting anything. This sequence is how an earlier Claude ADMX template gets replaced in Intune, following Microsoft's "Replace existing ADMX files" steps.